Marisol leads a four-person team at a museum's digital department. A junior colleague proposes letting an AI coding agent generate their first interactive interface for a Model Context Protocol (MCP) server, and she asks what the agent would base its design on.

The answer is the `create-mcp-app` skill. A skill is a folder of instructions and resources that an AI coding agent loads when relevant, and this one covers MCP Apps, the interactive UI applications that combine MCP tools and resources. It includes three kinds of material: architecture guidance, best practices, and working examples. The agent uses them to generate the project.

Marisol can look at the contents herself. After cloning `https://github.com/modelcontextprotocol/ext-apps.git`, she finds the skill in the folder `ext-apps/plugins/mcp-apps/skills/create-mcp-app`. The agent must have Skills support to use it.